# Decision guide: which flag answers a question about Claude artifacts?

The Claude Compliance API endpoint `GET /v1/compliance/organizations/{organization_id}/settings` returns the settings an organization enforces, several of them true/false flags about artifacts. Choose the flag by the question being asked. Quoted text is the label in organization settings, which can change and can differ between organizations.

**Can members work with artifacts at all?** Start with `artifact_publishing_enabled` ("Artifacts"), which covers creating, editing and sharing. A false value is not a full shutdown, because some existing artifacts and links keep working.

**Who can an artifact be shared with?**

- For the entire organization, read `artifact_organization_wide_sharing_enabled` ("Organization-wide sharing").
- For public links, read `artifact_external_sharing_enabled` ("External sharing"). Even when it is false, an admin can permit a public link for one particular artifact.
- For email invitations to outsiders, read `artifact_outside_organization_invites_enabled` ("Email invitations outside your organization"). Invitations within the parent organization fall under a separate setting.

**Can people see who has an artifact open?** That is `artifact_presence_enabled` ("Viewer activity").

**What can an artifact draw on?** Use of Claude inside an artifact is `ai_powered_artifacts_enabled` ("AI-powered artifacts"). Use of connectors is `artifact_connectors_enabled` ("Enable artifact connectors").

**Can members put a recording into a Motion artifact?** Check `artifact_motion_record_enabled` ("Record in Motion"). It tells whether members can capture their screen, camera and microphone and add the result to a Motion artifact.

Public links and outside email invitations have different flags, so a question about reach beyond the organization calls for reading both.